**Q: What exactly am I approving on QuickDesign's consent screen when I connect it to claude.ai?**

The consent screen lists the scopes, meaning the kinds of access being requested, and the quickdesign skill's MCP reference quotes them as: "Search Spy Brands library, view ads, look up models / costs, list your designs". Spy Brands is QuickDesign's competitor ad library. Below that list the screen asks you to choose Allow or Deny. The screen appears in a popup that claude.ai opens to `my.quickdesign.io/mcp/authorize` after you add QuickDesign's MCP server as a custom connector. Choosing Allow lets claude.ai obtain a token in the background, and the connector then turns green.